A construction supplier has just received a new bid request, and Hollis, the bid coordinator, wants to set it up, see what else is open and fill in responses as they arrive. He asks which of those steps Claude can reach.

The supplier uses Loopio, an RFP and proposal response platform. The Loopio plugin for Claude, which requires an active Loopio subscription, has five tools for projects and their entries:

```
list_projects
create_project
list_project_entries
create_project_entry
update_project_entry
```

Two of them concern whole projects: `list_projects` and `create_project`. The other three concern the entries within projects: `list_project_entries`, `create_project_entry` and `update_project_entry`. Going by these names, Hollis can list and create projects, and he can list, create and update project entries.